When existing records are not enough and new code must be written to time Claude API calls, where that code lives matters. An application lacking any logging of its own gets the measurement code behind a flag. Otherwise, the destination is the program that runs the project's evaluation tasks, known as the eval's runner.